A developer is building an inventory assistant for a chain of hardware stores. To answer "which branches are low on paint?", the assistant looks up each branch separately, and every lookup means another turn through the model before the next one starts.

Programmatic tool calling on the Claude API fits this job. Claude writes code that calls your tools from inside a code execution container, which is a sandbox where Claude's code runs. The branch lookups then happen within one script instead of needing a round trip through the model for each tool call.

To set it up, include the code execution tool at version `code_execution_20260120` or later, and add `"allowed_callers": ["code_execution_20260120"]` to the definition of the stock lookup tool. Your application still supplies each lookup's result, but Claude is not sampled between the calls.